Six speed ideas for a pharmacy-chain shelf-label writer, built on the Claude API, ended up scattered across chat threads, a sticky note and two spreadsheets. Nobody can tell at a glance which ideas were examined or how they did.

A measured latency-optimization search, in which many changes are weighed against each other on an eval, gathers this into one options table. A lever is any change that might speed up the workload, and every lever looked at gets its own row under this header:

```text
Option | What it moves | Status | Result: seconds, quality, cost | Note
```

The rule is one row per lever looked at, so an idea that was considered and never run still appears, with a status of "not tried". For the label writer, all six ideas become six rows with the same five columns.